A query that returns wrong results or no results, without raising any error, is what a silent schema change looks like after a vendor upgrade. Separately, reading an ERP's schema directly can void support with some vendors, a commercial risk that belongs to the customer, who should be asked to confirm where they stand. These are the two costs that the Claude for Manufacturing plugin's custom-connector skill names for connecting through a database view or replica, Tier 4 of its seven-tier access ladder.